**We already run a DLP scanner. Is wiring it to Claude an unusual setup, or a well-trodden one?**

Well-trodden: data loss prevention (DLP) is the most common deployment of Inference hooks. The feature, available to Claude Enterprise organizations, has Anthropic send each governed conversation transcript to an AI security server, an HTTPS service that you or your security vendor operates, and wait for a verdict before inference.

In the DLP pattern, that server forwards the transcript to your scanner and returns a deny for prompts carrying regulated or classified material. A denied request never reaches the model. Everything else gets an allow verdict and proceeds:

```json
{"action": "allow"}
```